The `github_repository` resource type mounts a GitHub repository into a Claude Managed Agents session container. It is passed in the `resources` list on `sessions.create`, with further fields elided here:

```
resources: [{type: "github_repository", ...}]
```

The Slack × Claude Managed Agents quickstart in anthropics/claude-quickstarts lists this GitHub repo mount among the extensions that Claude offers once the base bridge works.